**Finding a Claude model with the `jp` prefix on Amazon Bedrock**

Eight Claude models accept `jp` as the routing prefix of their Amazon Bedrock inference profile ID, and each also accepts `global`, `us`, `eu` and `au`. In the Opus line they are Claude Opus 5.5 (`anthropic.claude-opus-5-5`), Opus 4.8 (`anthropic.claude-opus-4-8`) and Opus 4.7 (`anthropic.claude-opus-4-7`). The Sonnet line contributes Claude Sonnet 5.5 (`anthropic.claude-sonnet-5-5`), Sonnet 4.6 (`anthropic.claude-sonnet-4-6`) and the deprecated Sonnet 4.5 (`anthropic.claude-sonnet-4-5-20250929-v1:0`). Claude Haiku 5.5 (`anthropic.claude-haiku-5-5`) and Haiku 4.5 (`anthropic.claude-haiku-4-5-20251001-v1:0`) complete the list. Joined with a period, an ID reads `jp.anthropic.claude-haiku-5-5`.